Reviewing a pull request, a policy owner sees a network rule that names a host but no programs, and cannot tell whether it allows everything or nothing.

NVIDIA OpenShell's own tools disagree, as the openshell-policy reference in anthropics/claude-quickstarts found. The prover reads a rule that lists no binaries as no program, so it proves inside any ceiling (the signed limit on an agent's network access). `openshell policy update` calls the same rule "any binary".

On a live 0.1.2 sandbox it matched no program. curl and a copy of curl were both denied, while the same endpoint with curl listed let curl through.

That result rests on the `require_binary_identity` setting. For that reason the reference's `Enforced` answers `unsupported` for such a rule unless the boundary holds it too. Listing the intended binary avoids the ambiguity.